**Checking which skills came from claude.ai**

Claude Code labels skills downloaded from a claude.ai account so they can be distinguished from other skills. Typing `/` brings up the command menu, where those skills are marked as coming from claude.ai. Two other views collect them into a group headed `claude.ai sync`. One is the output of `/context`, and the other, the command to run for seeing what synced, is `/skills`.